A program officer at a family foundation notices that several grantees can now afford AI subscriptions but have barely started using them. He asks what else might be standing in the way.

Anthropic reported an answer on October 26, 2026, when it released the Claude for Nonprofits plugin. "Cost is only one barrier," it wrote, and it said nonprofits had named two others. One was a lack of people with the skills to put AI to work. The other was a lack of tools built specifically for how nonprofits operate. Anthropic paired each barrier with a response. For skills, it pointed to Claude Corps, its program that places early-career fellows in US nonprofits, along with adoption partners and live webinars. For tools, it pointed to the plugin's skills, which it built with about 30 organizations in its Design Partner Circle.